On her first day maintaining a veterinary clinic scheduling product, a developer inherits a file holding a checkpoint, the signed statement that commits to every entry in the organization's Access Transparency log so far. Its tree size is 1180. From a terminal, she wants to ask whether today's log still builds on it.

The Compliance API's consistency endpoint for the transparency log (beta) answers this. She passes the saved tree size as `from`:

```bash
curl --fail-with-body -sS -G \
  "https://api.anthropic.com/v1/compliance/transparency_log/consistency" \
  --data-urlencode "from=1180" \
  -H "x-api-key: $ANTHROPIC_COMPLIANCE_ACCESS_KEY" \
  -H "anthropic-version: 2026-10-21"
```

The key is the same one, with the same scope, that reads the Activity Feed. The response carries proof hashes and the latest signed checkpoint. Endpoints and response shapes can change during the beta.